**The `arguments` field of `prompts/get`**

`arguments` is an optional field in the parameters of a `prompts/get` request in Model Context Protocol (MCP) version 2026-07-28. It holds the arguments that are used for templating the prompt the client asks for. The type is `{ [key: string]: string }`, a map in which each value is a string. A request for the `code_review` prompt, for example, passes its Python snippet as a string under the key `code`.

```json
"name": "code_review",
"arguments": {
  "code": "def hello():\n    print('world')"
}
```